An event with `class_uid` `3004`, `category_uid` `3`, `entity.type_id` `99` and `entity.type` `Security control attestation` follows Anthropic's Compliance API mapping to Open Cybersecurity Schema Framework (OCSF) 1.6.0. The numbers stand for Entity Management, Identity & Access Management and Other, in that order. Events of this class describe an operation on a managed entity, which in this case is an organization's attestation for a security control. Your pipeline writes these four constants each time it converts the Security posture activity `org_security_control_attestation_updated`.